**Q: We keep Office Store access turned off for users. I assume I have to switch it on before deploying Claude for Outlook?**

No, you can leave it as it is. The setting that lets users access the Office Store, which Microsoft has renamed Microsoft Marketplace, is not required for an admin deployment of Claude for Outlook. According to Microsoft, that setting does not apply to Outlook add-ins. You deploy from the Microsoft 365 Admin Center under Settings, then Integrated apps. What matters for people installing the add-in on their own is a different control: the My Marketplace Apps user role in Exchange Online.